A logistics broker's platform team already standardized on `ML-DSA-65` for signing, and wants to know whether its freight-quote portal can use the same algorithm to prove the app's identity when collecting tokens after a Claude account login.

It can. For signing in with Claude (beta, so details can change), the `token_endpoint` is `https://auth.claude.com/v1/oauth/token`, and the discovery document describes client authentication there in two fields.

`token_endpoint_auth_methods_supported` lists three methods: `private_key_jwt`, `client_secret_post`, and `none`.

`token_endpoint_auth_signing_alg_values_supported` lists twelve algorithms:

- `ES256`, `ES384`, `ES512`
- `PS256`, `PS384`, `PS512`
- `RS256`, `RS384`, `RS512`
- `ML-DSA-44`, `ML-DSA-65`, `ML-DSA-87`

This list concerns client authentication only. ID tokens have a separate field, which lists just `ES256` and `RS256`.